A mobile developer named Ruslan likes to have Claude Code in VS Code split a large refactor among several agents. He kept a scratch note of which agent was doing what, because he lost track of them once the work began.

Claude Code 2.1.334, released December 1, 2026, improved how agents appear in the new look of the VS Code extension. Agent rows began naming the agent and its task. The agent map showed each working agent's latest step and folded the earlier steps, so current activity stayed in view. Once an agent finished, its card showed its report.

For Ruslan, that covers the three stages of his note: the row says who has which task, the agent map says where each working agent has got to, and the finished agent's card holds the result. These improvements were made for the new look only.